Thinking on Claude Opus 5.6 is adaptive and always on. "Adaptive" means the model itself decides how much to think, and the developer steers that depth with the effort parameter. On the Claude API, effort defaults to `medium` for `claude-opus-5-6`. A different mode, extended thinking, is the manual one that uses `budget_tokens`. That mode belongs to earlier Claude models, so effort is the control to use with Claude Opus 5.6.